A board game publisher hired Devraj to build a rules helper on the Claude API. Some rules are three words long and others run for two paragraphs. He wants every reference in an answer to show one complete rule, never half of one.

Custom content documents in the citations feature fit this. Citations are the structured references Claude returns to show which supplied text supports an answer. With a custom content document, Devraj defines his own chunks, which can be any size, and so controls the minimum citation unit: the smallest piece of text a citation can point to. Plain text documents fix that minimum at one sentence. Using the Anthropic Python SDK, he wraps each rule as its own chunk, where `rules` is his list of name and text pairs:

```python
documents = [
    {
        "type": "document",
        "source": {"type": "content", "content": [{"type": "text", "text": text}]},
        "title": name,
        "citations": {"enabled": True},
    }
    for name, text in rules
]
```